"Scope / quality bar / baseline / platform / pages fetched, with dates" heads a Claude API cost report from `/claude-api cost-optimize`. This opening part states the assumptions fixed at the start of the pass. The token profile comes directly after it. Those two parts, joined by the chosen levers (cost-cutting changes) and the measured expectation that each carries, go into the deliverable called the cost profile and plan.